**Want to poll my Mastodon followers. Is there a Claude skill for that?**

There is one in the Mastodon Posts Skills - Automations.app plugin, which Automations.app offers in the Claude marketplace. The skill is named `mastodon-community-feedback-poll`. According to the plugin's listing, it prepares two things: neutral Mastodon poll drafts and interpretation plans, which deal with how the results will be read. Both are meant to respect four considerations. The first is instance limits, the limits of the Mastodon server in use. The second is single/multiple choice semantics, the difference between a poll that allows one answer and one that allows several. The remaining two are participant privacy and self-selection bias, the skew that arises because respondents choose for themselves whether to vote.